A deleted branch has different effects in a Claude Code self-hosted session depending on the git source it belongs to. For the source the session pushes results to, the session fails. For a source the session only reads from, the runner skips it and continues on the remaining ones. The exception is when skipping would leave no repository at all, in which case the runner fails the session; before v2.1.228, such a session started in an empty directory. Self-hosted environments are in public beta on Team and Enterprise plans.